Order of operations tripped up a weather-data startup with a standalone Claude Console organization. Its developer made an admin credential on Monday, had activity recording switched on Wednesday, and still cannot fetch any events.

A Console Admin API key (`sk-ant-admin01-...`) can call the Activity Feed of Claude's Compliance API only once the Compliance API is enabled for the Claude Console organization. Timing matters a second way: the key is given `read:compliance_activities` only if the Compliance API is on at the moment of creation, and it never picks up Compliance API scopes later. Monday's key stays without the scope however long the developer waits.

In a standalone organization, an organization admin first turns on the **Compliance API** toggle at `platform.claude.com/data-controls/compliance`, which takes effect immediately. The admin then creates a fresh key on the **Admin keys** page and uses it for `GET /v1/compliance/activities`.